**Our DBA runs migrations under one Postgres role, and the self-hosted Claude Managed Agents servers connect as another. Do I have to grant privileges by hand after each migration?**

No. Name your servers' database role in `store.migrate_grant_to` (`CMA_STORE__MIGRATE_GRANT_TO`), and every run of the `migrate` command grants that role the privileges it needs. The value is the role the servers use, not the one that runs the migration. It has no default and applies only with `store.backend: postgres`.

```yaml
store:
  backend: postgres
  migrate_grant_to: cma_server
```

Here `cma_server` stands in for your own role name. Kubernetes deployments do this differently: set the Helm chart's `migrate.grantTo` value in place of the server setting.